A quality assurance lead at a health plan once found a closed case with an empty field and no written reasoning. She now asks of any new tool what it verifies before calling a review finished.

For the prior-auth-review-skill in Anthropic's anthropics/healthcare repository, the answer is a four-item checklist that Claude must verify before completing the prior authorization workflow:

```
- [ ] All required waypoint files created
- [ ] Decision has clear rationale documented
- [ ] All required fields populated
- [ ] Output files generated successfully
```

Waypoint files are the JSON outputs of the skill's two stages, `waypoints/assessment.json` and `waypoints/decision.json`. The second and third items address the exact gaps she found before: a missing rationale and unfilled fields.